**Unified Claude and custom roles**

Unified Claude, which brings chat and Claude Cowork together, did not reach every role when it became on by default for eligible existing Claude Enterprise organizations. Custom roles that had unified Claude turned off did not get it in that change. Anthropic's Claude changelog tied the statement to the day of the announcement: "Custom roles with unified Claude turned off also don't get it today."